**Seeing the versions of one Managed Agents agent on Amazon Bedrock**

A developer who runs Managed Agents (beta) through Amazon Bedrock and wants to know which versions a particular agent has can get them with one read request. The path begins with `/anthropic/v1/agents/`, continues with the agent's ID and ends in `/versions`:

```
GET /anthropic/v1/agents/{agent_id}/versions
```

This operation of the Claude API is named List Agent Versions (Amazon Bedrock).